**Troubleshooting: the unlink endpoint returned 503**

*Applies to:* Linked billing in Claude Platform OAuth, a beta service.

*Symptom.* Your back end called `POST /v1/user_profiles/{id}/unlink` on the Claude API, with your app's client ID in `oauth_app_id`, and received a `503`.

*What it means.* The endpoint ends every connection of your app on a user profile, a connection being the record that ties the customer's Claude organization to that profile. After a `503`, only some of them may have been ended.

*Fix that works at any time.* Take each `connection_id` that you had stored before the failed request and send a revocation request for it to `auth.claude.com`. This ends whatever remains. If the customer made a new connection in the meantime, it is untouched.

Note that the credentials change when you switch routes. The unlink endpoint on `api.anthropic.com` takes your operator service account and the `user-profiles-search-2026-08-30` beta header. The revocation request takes your app's client authentication and no beta header.

*Retrying the same call.* Repeating the unlink with backoff works within a day of the first request. It has a side effect: a connection that the customer made since then is ended too.

*Why a late retry can mislead.* Normally an empty `revoked_connection_ids` in the response means that no connection was active. More than a day after the failure, a repeat can return `200` with an empty list, yet it doesn't revoke what is left of the connections that the failed request ended. Those connections can keep OAuth tokens or billing access, so use per-connection revocation at that point.